**Catching changes to the offline Claude Desktop package on its way to a device**

When others could alter the installer before it arrives, verify it where it lands, using the method that fits the Ubuntu release. Ubuntu 22.04 has a `gpg` too old for the signature check, so compare checksums from the computer that verified the signature and from the device:

```bash
sha256sum claude-desktop-offline.deb
```

Proceed only when the two match, and keep the first result apart from the file, since whoever can tamper with one could tamper with both. Devices on Ubuntu 24.04 or later instead receive the `.asc` file and `key.asc` and rerun the `gpg` and `dpkg-deb` checks. This applies to the offline `.deb` of Claude Desktop on third-party (3P).